Path B in the StockPilot workshop's `forecasting` skill means spawning a forecaster subagent rather than having the main agent calculate demand. Any one of four conditions triggers it: the horizon is longer than 14 days; the product's `is_seasonal` flag is 1; `promo_next_month` is 1 or the task mentions a promo; or recent sales show a visible trend break. The conditions do not need to occur together, so a 30-day horizon alone is enough to send the forecast down this path.